**Why the tickets were still handled properly after history was cleared**

Every ticket in the Claude Cookbook demo of November 24, 2025 ended up properly classified, prioritized, routed and answered, even though the agent's conversation history was cleared twice. What survived each clearing was a summary holding the state the agent needed: which ticket IDs had been processed, their categories and priorities, the teams they went to, and overall progress. Those summaries were produced by SDK-based automatic context compaction, which the Anthropic Python SDK turns on with `compaction_control`. Users of Opus 4.6 were pointed to server-side compaction instead.